**Clearing the namespace for a fresh Argo CD sync**

Before syncing a Claude Enterprise MCP tunnel again after a setup failure, the stale setup Job, its log and the related objects have to go. An object that lingers afterward needs its `argocd.argoproj.io/hook-finalizer` finalizer taken off, and `kubectl edit` is one way to do that. All of the leftovers are selected by the name `mcp-tunnel-setup` (with your own install name in place of `mcp-tunnel`, if different):

```bash
kubectl delete job,sa,role,rolebinding,netpol -n mcp-tunnel \
  --field-selector metadata.name=mcp-tunnel-setup
```